The **Tunnel token** replaces both the banner and the **Beta token** on a research preview MCP tunnel's page in claude.ai when the Claude Enterprise organization lacks access to MCP tunnels. After a leak, the actions that the page allows on this token select the procedure. If you can show its value, use the steps for a tunnel marked "This is a beta tunnel," which archive the tunnel permanently. If rotating it is all you can do, use the steps for a **Beta token**.